`type`, inside the `thinking` field of a Claude API request, interacts with the prompt cache. Changing it from one request to the next makes cached messages miss. Moving from `{"type": "adaptive"}` to `{"type": "disabled"}`, on a model that accepts the second value, is such a change. Holding the thinking type steady across a conversation's requests avoids this cause of misses.